**"Advanced file analysis in Chat" setting: minimum Claude Desktop version**

The "Advanced file analysis in Chat" setting is under Config > Product availability in Claude for Government. Release 2026.09.02.1 introduced a breaking change that made the setting apply only on Claude Desktop 1.14271.0 or later. One earlier version had the feature, Claude Desktop 1.13576.0, and on that version the feature is off until the app is updated.